"Account posture" and "exact failure" are two of the routing questions that the Zoom plugin's phone reference says to ask first about a Zoom Phone issue. Account posture covers whether a Zoom Phone license is assigned, whether the user is enabled, admin permissions, and site/queue scope. Exact failure means the HTTP status, the Zoom `code` and `message`, the endpoint or event name, and a sample payload. The reference belongs to the partner-built Zoom plugin for Claude, kept in anthropics/knowledge-work-plugins.